To invoke a skill of Anthropic's Claude for Law School Clinics plugin as a slash command, the pattern is:

```
/legal-clinic:<skill>
```

The `<skill>` part corresponds to a folder under the plugin's `skills/` directory, where folders such as `draft/`, `memo/` and `deadlines/` live. The supervising professor's clinic configuration is produced by the one-time setup called the cold-start interview, which writes it to `CLAUDE.md`. Both conventions come from the `legal-clinic` plugin in the claude-for-legal repository.